# Code review: a nightly Claude Code script

A pull request adds three non-interactive Claude Code runs, each using the `-p` flag:

```bash
claude -p "Audit the repository for dead code" --model fable
claude -p "Summarize open TODO comments" --model sonet
claude -p "Review yesterday's commits" --model claude-opus-4-1
```

**Line 1: this can spend usage credits silently.** On some plans and seat tiers, Fable usage bills to usage credits rather than the plan's included limits. An interactive session can ask for consent, but Claude Code never asks in `-p` mode. A Fable request that would bill to credits is simply billed. Before merging, open `/model` interactively on the same account and see whether the Fable row reads "Requires usage credits".

**Line 2: the typo will not stop the launch.** Claude Code doesn't reject a mistyped `--model` value up front. The session starts, and the first request produces "There's an issue with the selected model". On the Anthropic API, a warning can suggest the closest name when the value nearly spells a model name or alias and doesn't start with `claude-`. Change it to `sonnet`.

**Line 3: this ID does not pin Opus 4.1.** By default, a session started on the Anthropic API with a Claude Opus 4 or Opus 4.1 ID runs on whichever model the `opus` alias resolves to. Writing `--model opus` states what will really run.

**A question from the author:** would `/model` inside a `-p` run change the saved default? It would not. In non-interactive mode a model set with `/model` applies to the current session only, and the command needs Claude Code v2.1.205 or later in that mode.